The Brand24 app for Claude can be used for competitor comparison, according to its Claude marketplace listing. The example prompt is "Compare my brand with competitors." The listing says this analyzes four measures across multiple brands: share of voice, sentiment, reach and discussion volume. It also states that the user does not have to build reports manually to get the comparison, which rests on the user's Brand24 data.